**Adding a "more pages available" hint to my tool's search hits**

*My paginated search tool appends a text block after the results. The Claude API refuses it. What's the accepted shape?*

A `tool_result` content array that contains even one `search_result` block may hold nothing except `search_result` blocks. Your trailing `text` block breaks that rule and causes the validation error, even though a user message would accept the same combination.

Move the hint into the `content` array of one of the results:

```json
{
  "type": "search_result",
  "source": "https://docs.company.com/guide",
  "title": "User Guide",
  "content": [
    { "type": "text", "text": "Export reports from the Settings menu." },
    { "type": "text", "text": "More pages of results are available." }
  ],
  "citations": { "enabled": true }
}
```

Text placed there becomes citable, so word it as something you would accept seeing in a citation.